**Glossary: terms used with Claude's structured outputs**

**Structured outputs.** The collective name for two Claude Platform features that help code parse what Claude produces. One is JSON outputs and the other is strict tool use.

**JSON outputs.** The feature that sets the format of Claude's response. A request turns it on through `output_config.format`.

**`output_config.format`.** The request field that carries `type: "json_schema"` and a `schema`. SDK helpers populate it on the developer's behalf and parse the reply into the developer's own type.

**Strict tool use.** The feature enabled by `strict: true` on a tool. It guarantees schema validation on tool names and inputs, and it is the one to pick when invalid tool inputs break an application. It works alone or alongside JSON outputs in one request.

**`text` block.** The content block in which the JSON from JSON outputs arrives.

**`tool_use` block.** The content block that holds a tool call. A request that uses both features might get this block first or might get the JSON in a `text` block, so code must check each block's type.

**Direct output.** The only part of an exchange that the response schema governs. Tool calls, tool results and thinking fall outside it, which leaves Claude free to think and still finish with structured output.

**Grammar pipeline.** The pipeline that JSON outputs and strict tool use share. Because they share it, the same Zero Data Retention terms cover both.

**Zero Data Retention (ZDR).** Structured outputs have qualified ZDR eligibility, and restrictions apply to Covered Models. Prompts and Claude's outputs are not stored. Only the JSON schema is cached, for up to 24 hours since it was last used.